**I left Send file content off in Inference hooks, so my server never sees document text, right?**

Not quite. In Claude Enterprise Inference hooks, **Send file content** governs only file frames, the requests that beta file checks send about uploads. Prompts travel separately as prompt frames while **Check prompts and tool calls** is on, and it is on by default. Once your AI security server allows a file, a prompt frame can contain text extracted from it.

Switching **Check prompts and tool calls** off keeps that extracted text away from your server, at a real cost in coverage. Members' prompts, tool calls, and text that an app puts in a message all stop arriving too, so your server checks none of them. Some organization types, including those on a HIPAA-ready Enterprise plan, can't turn that switch off or use the file settings.